**Commits without the credit line**

Mei maintains a small game engine and lets Claude Code write her commits and pull requests. She prefers bare messages, so after each session she edits the text by hand to delete the credit that was added.

One line in `settings.json` replaces that chore:

```json
{
  "attribution": false
}
```

Claude Code 2.1.281, released September 23, 2026, added this value, which hides all commit and PR attribution. There is a catch for shared files. Older CLI versions skip a settings file that holds `"attribution": false`, so the file's other settings are passed over too. In a file used across versions, such as one checked in for contributors who may not have updated, the object form of `attribution` should stay. Mei uses the `false` value only in a settings file that her own up-to-date CLI reads.